**How many threads fit in one page of a Managed Agents session listing**

One page of a session's threads holds no more than 1000 results on the Claude API's Managed Agents beta. A request that names no page size gets that same cap, since the default equals the maximum. Smaller pages are requested by passing a lower int32 value in the optional query parameter that controls page size on List Session Threads (`GET /v1/sessions/{session_id}/threads`), which is named `limit`.